**Q: Command to hook a remote HTTP MCP server into Claude Code? Need auth and global scope too.**

The `build-mcp-server` skill in Anthropic's `mcp-server-dev` plugin gives this command for adding a remote streamable-HTTP MCP server to Claude Code:

```bash
claude mcp add --transport http <name> <url>
```

Replace `<name>` with the server's name and `<url>` with its deployed URL. Two flags cover the rest of the request. Adding `--scope user` makes the server global, and adding `--header "Authorization: Bearer ..."` supplies authentication, with the bearer token in place of the dots. Nothing has to be installed first, because a deployed remote server is connected by its URL alone.